**`--start-dir` on the Claude Code self-hosted runner**

`--start-dir` is an option of the self-hosted runner, added in Claude Code 2.1.330 on November 20, 2026. It has Claude start its work in a folder of a repository. Its environment variable form is `SELF_HOSTED_RUNNER_START_DIR`. The option changes where the work begins and does not change configuration loading: settings and hooks load just as they would if it were absent.